**Does toggling thinking per message hurt Claude prompt caching?**

*I assumed the cache only looked at message text. My router changes the thinking type and effort depending on how hard each user turn looks. Is that harmless?*

It can cost you cache hits. On the Claude API, `thinking.type` and the top-level effort setting are part of the prompt that gets cached, so changing either one can stop previously cached content from matching, even when the earlier messages are untouched. Choose both values when the conversation starts and hold them constant through the last turn.

Your router can still vary how much Claude reasons. Per-message effort adjusts effort partway through a conversation while keeping the cache, so send your per-turn decisions through that and leave the top-level effort alone.